Every morning Caio, who handles customer service for a pet supplies store, needs to know which orders are still open and how far along each one is. The store sells on several marketplaces and records its sales in Bling, and buyers keep writing to ask about their purchases.

Bling MCP, the Claude marketplace plugin that connects a Bling account to Claude, covers this under its Sales & Orders capability. It lets users query open sales orders, track order statuses and monitor fulfillment across multiple marketplaces. Caio can ask Claude in natural language which sales orders are open or what status a particular order has.

Among the plugin's listed tools, two carry sales orders in their names for creating and retrieving them:

```
createSalesOrder
getSalesOrder
```